Shortened session length, the session duration control for Claude Enterprise organizations and Console accounts, serves a security purpose. It limits how long a compromised session could remain valid, which helps protect the organization. The setting works by placing a maximum length on every user's session, so that a new sign-in is required when the selected period ends, even for someone who has been active in Claude.